**Compiler can't resolve `EventSendParams` or the custom tool result class. Packages? Anthropic Java SDK, Managed Agents.**

Both classes sit in `com.anthropic.models.beta.sessions.events`. Returning a custom tool's output to a Claude Managed Agents session takes these two imports:

```java
import com.anthropic.models.beta.sessions.events.BetaManagedAgentsUserCustomToolResultEventParams;
import com.anthropic.models.beta.sessions.events.EventSendParams;
```

The first class describes the result: `.customToolUseId(...)` takes the id of the `agent.custom_tool_use` event, and `.addTextContent(...)` takes the output text. The second is the request wrapper. You add the result with `EventSendParams.builder().addEvent(...)` and pass the built params to `client.beta().sessions().events().send(session.id(), ...)`.

Before any of that runs, inspect the event's `evaluated_permission`. Confirm an `ask` ahead of running the tool, and neither run nor answer a `deny`.